An engineer at a tutoring company is building a flow that books a lesson as a Zoom meeting, moves it when a student reschedules, and removes it on cancellation. He hopes the MCP tools in the Zoom plugin for Claude can do all three.

They cannot, as the tool set currently stands. The plugin's `zoom-mcp` skill states that the current Zoom MCP tool surface does not expose deterministic tools to create, update or delete meetings. The main server offers `search_meetings`, `get_meeting_assets`, `recordings_list` and `get_recording_resource`, which search and retrieve. When someone needs explicit meeting CRUD operations (create, read, update, delete), the skill routes the work to the plugin's `rest-api` skill at `../rest-api/SKILL.md`. The engineer builds booking, rescheduling and cancellation on the REST API.